**Q: Our users type nearly the same request over and over, something like "explain this error." Is there a cheap way to give them a shortcut from our MCP server?**

Define a prompt. In the Model Context Protocol (MCP), a prompt is a parameterized message template that the host shows as a slash command or menu item. The `resources-and-prompts.md` reference of the `build-mcp-server` skill (`mcp-server-dev` plugin, anthropics/claude-plugins-official) recommends prompts for canned workflows that users run repeatedly, and its examples are `/summarize-thread`, `/draft-reply` and `/explain-error`.

On cost and benefit, the reference's own words are "Near-zero code, high UX leverage." The handler only builds a message from the arguments that the user supplies.